**How to bring a new hire into Claude Enterprise and place them in a team group**

Three Admin API steps take a person from outside a Claude Enterprise (claude.ai) organization to membership in a group. All of them need an Enterprise Admin API key whose scopes (named permissions on the key) match the request.

1. **Send the invitation.** Call `POST /v1/organizations/invites`, which needs `write:members`. An invitation email goes out. While you wait, `GET /v1/organizations/invites/{invite_id}` shows the status of that invite and `GET /v1/organizations/invites` shows all of them; both need `read:members`. If the hire falls through before acceptance, `DELETE /v1/organizations/invites/{invite_id}` withdraws the invite, again with `write:members`.

2. **Find the member's ID.** Accepting the invite makes the person a member. `GET /v1/organizations/users` lists members and can look one up by email address, and `GET /v1/organizations/users/{user_id}` reads one whose ID you already hold. Either works with `read:members`. With cURL, the key goes in `x-api-key`, and `anthropic-version` travels with it:

```bash
curl https://api.anthropic.com/v1/organizations/users \
  -H "x-api-key: $ANTHROPIC_API_KEY" \
  -H "anthropic-version: $ANTHROPIC_VERSION"
```

Here the two shell variables hold your Admin API key and the API version you use.

3. **Add them to the group.** Send `POST /v1/organizations/rbac_groups/{rbac_group_id}/members`, then confirm with a `GET` on that same path. Group writes need `write:rbac_groups` and group reads need `read:rbac_groups`. A wrong placement is undone with `DELETE /v1/organizations/rbac_groups/{rbac_group_id}/members/{user_id}`.

Should the organization role need adjusting, `POST /v1/organizations/users/{user_id}` changes it with `write:members`. Only `user` and `managed` can be assigned this way, and `managed` (permissions come from the custom roles attached to the member's groups) additionally requires `write:rbac_groups`.